A developer who already works with Claude Managed Agents agents through `client.beta.agents` in Anthropic's Ruby, Python or TypeScript SDK may next need sessions. Only the last segment of the path changes. Session operations for this beta feature are found at `client.beta.sessions`, and that spelling is identical in all three of those languages.